Omar maintains a gateway for a software consultancy. The gateway already adds Google credentials to each request it forwards, so there is no reason for Claude Code on developers' laptops to send a Google token too.

The consultancy uses Claude Models on Google Cloud (Anthropic managed), the Claude API that Anthropic runs through a customer's Google Cloud project, with Claude Code v2.1.307 or later. The optional variable `CLAUDE_CODE_SKIP_ANTHROPIC_GOOGLE_CLOUD_AUTH` covers this arrangement. At `1`, it stops Claude Code from sending any Google access token. It is meant for cases where the gateway attaches the Google credentials on its own.

```json
{
  "env": {
    "CLAUDE_CODE_USE_ANTHROPIC_GOOGLE_CLOUD": "1",
    "ANTHROPIC_GOOGLE_CLOUD_BASE_URL": "https://gateway.example.com",
    "CLAUDE_CODE_SKIP_ANTHROPIC_GOOGLE_CLOUD_AUTH": "1"
  }
}
```

Here `ANTHROPIC_GOOGLE_CLOUD_BASE_URL` points Claude Code at the gateway's address.